Configuring an agent from SDK code to send its signed identity token in self-hosted Claude Managed Agents takes a workaround. One route is a plain JSON request. Another is an extra field on the MCP server entry, or, where the SDK's page shows only top-level extra fields, the entire `mcp_servers` list sent as one. The reason is that the SDK has no `auth` or `agent_token_header` field. An entry in JSON looks like this:

```json
{
  "type": "url",
  "name": "tickets",
  "url": "https://mcp-gateway.example.com/tickets",
  "agent_token_header": {"audience": "https://mcp-gateway.example.com"}
}
```